Three people at a logistics startup want different kinds of help with pull requests. Aisha only wants a second opinion on her change. Ben wants fixes made as feedback arrives, but from the cloud instead of his laptop session. Carla, who runs the platform team, wants agents covering entire repositories on the company's bill.

Claude Code's `/ship` and `/steward` commands run in a developer's own session to get one pull request ready, so other features suit these three better:

- Aisha uses `/code-review`, which gives a review alone.
- Ben uses Auto-fix or `/autofix-pr`, which make fixes as feedback arrives, from a cloud session.
- Carla uses Claude Ship, which provides agents for whole repositories, billed to an organization.

`/ship` remains the choice for a finished change that needs a pull request, a review, and follow-up fixes, while `/steward` skips the review on an open one.